**When is Anthropic's October 2026 Claude review webinar, and what's it for?**

Anthropic listed the live webinar "Claude Rearview Roadmap Review: October 2026" for Oct 22, 2026, from 2:00 to 2:45 PM PT, which makes it a 45-minute session. According to the listing, the Anthropic product team was to give a live look back at what had shipped. The team was also to explain what each change meant for an organization's admins and for its users.